A freight broker's staff copy shipment details into a carrier's booking portal and an old desktop dispatch program. Neither application offers an API, so the developer has nothing to integrate with except the screens themselves.

Claude Platform covers this case with the browser and computer toolsets in the Anthropic Python and TypeScript SDKs, both in beta. They let a developer build an agent that works inside a web browser or on a desktop, including in applications with no programmatic interface. The browser toolset suits the booking portal, and the computer toolset suits the dispatch program.

The developer supplies a driver, the component that operates the browser or desktop. The SDK passes Claude's calls to that driver and returns the results to Claude. A driver published by a provider is the recommended place to begin.